**Percentage and reset date shown, but no dollars**

If a developer's `/usage` and status line display the share of a Claude apps gateway cap used and its reset date but no dollar figures, check the Claude Code version and environment. The dollar figures come from their own request to the gateway. Before v2.1.295, Claude Code left that request out when one environment variable was set; from v2.1.295 on, it goes out regardless. The variable is `CLAUDE_CODE_DISABLE_NONESSENTIAL_TRAFFIC`.